**Screen reader mode in Claude Code**

Screen reader mode is an opt-in plain-text rendering of Claude Code for screen reader users, added in version 2.1.208. It can be turned on by a command-line flag, an environment variable or a settings entry:

```
claude --ax-screen-reader
```

```
CLAUDE_AX_SCREEN_READER=1
```

```
"axScreenReader": true
```

Claude Code 2.1.210 extended the mode so that it announces permission mode changes aloud when the user cycles modes with Shift+Tab.